**Getting sign-off between stages of a large task**

If you want to review a plan before a migration begins, or check audit findings before fixes are applied, put each stage in its own run. That is how to get approval checkpoints in Claude Code's script-driven orchestration, because a run has no way to collect your input midway. Apart from agent permission prompts and a usage-limit wait, it never pauses on its own. This constraint, no mid-run user input, is one the runtime applies to every Claude Code dynamic workflow.